**Q: We moved our repo to a different directory, and I also want my weekly Claude Code Desktop scheduled task to run on another day. Can an existing task be changed?**

Yes, both changes go through **Edit** on the task's detail page. In Claude Code Desktop, open the **Code** tab, click **Scheduled** in the sidebar (or **Routines** under the earlier name), select the task, and click **Edit**. The form lets you change the instructions Claude follows, the schedule, the folder the task runs in, and other settings. For your case, point the folder at the repo's new location and pick a different day under the Weekly schedule option, which shows a time picker and a day picker.